**The prefix check and history compaction**

The prefix check on Claude Platform models with preserved thinking counts every earlier message as part of a thinking block's prefix. Code that trims, collapses, or summarizes older turns while keeping the latest turns unchanged therefore alters the prefix of the thinking in those kept turns. Two fixes avoid the failure. The developer can let the Claude API write the summary, or can remove the thinking blocks from the kept turns.